Long-running tasks and asynchronous jobs point toward one of Anthropic's two ways to build with Claude. Direct prompting through the Messages API is best for custom loops and detailed control. For a task that runs for a long time, or one whose result is collected later, the better match is a configurable harness that already exists and runs in managed infrastructure. That product is Claude Managed Agents.